Advice on prompting Claude comes at two levels: guidance that is general, and guidance that is specific to a model. A developer who moves a working prompt to a different Claude model may want the model-specific kind, while a newcomer to the Claude API may start with the general kind. Anthropic provides both in one resource for Claude Platform, named Prompting best practices.